To someone who doesn't know the tag, `[verify]` (check this) on "effective February 1, 2026" reads as a plain date. So when the Role under `## Who's using this` in the practice profile is Non-lawyer, uncertain effective dates, phase-ins, thresholds and deadlines become "effective date: confirm with counsel" or "threshold: confirm with counsel". Each moves to a closing list headed "Things I'm not certain about — ask your attorney to confirm before relying on this:", stating what was said, what's uncertain and why it matters. Inline `[verify]` stays for lawyers. This instruction to Claude comes from the use-case-triage skill in Anthropic's ai-governance-legal plugin.